Eight closed deals worth a combined $91M in transaction value made up the first-year record of a team of two bankers, working in a market where one deal typically takes 9 to 12 months. Those figures come from Anthropic's customer case study on OffDeal, an AI-native investment bank that provides M&A (mergers and acquisitions) advisory to businesses making $1 to $20 million in annual profit.